**Q: Nine months of sales data seems like plenty to me. Why won't the Small Business plugin's inventory planner just estimate a seasonal bump from that?**

The inventory-planner skill in Anthropic's Small Business plugin describes a seasonal factor derived from nine months of data as "arithmetic performed on an assumption." The danger it points to is that the result looks like a real number, something like "1.6x for June", and then gets used to buy real stock. The skill's position is that the owner already knows their season better than such a figure does, and asking them takes one line. For that reason Claude is instructed to compute a seasonal multiplier only with at least 400 days of history and to ask the owner when there is less.